The scope of the `aws_review` retention mode on Amazon Bedrock is one AWS account in one Region. A platform that serves Claude to its own end customers sets it with `put-account-data-retention`, and the Region is part of the call:

```bash
aws bedrock put-account-data-retention --mode aws_review --region us-east-1
```

It isn't set once for all Regions. The mode is needed to serve Claude Fable models or Claude Opus 5.6 to end customers who don't use Enterprise Frontier Safeguards (EFS).